Marisa, a legal operations supervisor, has just answered a long run of setup questions about her company's AI rules and now sits unsure what to ask for next. The ai-governance-legal plugin in Anthropic's claude-for-legal repository plans for this moment. Its cold-start-interview skill, which learns a team's AI governance practice and writes it into a practice profile, tells Claude to offer "Want to see what I can help with?" before closing. If she says yes, Claude shows a specific list: vendor AI term review, use case triage, AI impact assessments, regulation gap analysis and policy drift sweeps. The skill's reasoning is that one offer solves both the cold-start problem (she doesn't know what to do first) and the value-prop problem (she doesn't know what the plugin can do). Had Marisa already named a concrete first task during the interview, Claude would skip the step.